**Recording an external user ID such as `usr_abc123` on a vault**

Suppose an application already identifies Alice as `usr_abc123` and wants that value saved with her vault, the Claude Managed Agents (beta) store for MCP server credentials. The Anthropic Java SDK handles this as metadata supplied at creation. The string is wrapped with `JsonValue.from`, imported from `com.anthropic.core.JsonValue`, and placed under the key `external_user_id`:

```java
var metadata = VaultCreateParams.Metadata.builder()
    .putAdditionalProperty("external_user_id", JsonValue.from("usr_abc123"))
    .build();
```

That object is then handed to `.metadata(...)` on the `VaultCreateParams` builder.